To burn captions into a finished UGC (user-generated-content style) ad, the words and their timing should come from what is actually spoken in the video. The fal-ai/workflow-utilities/auto-subtitle endpoint works that way: ElevenLabs automatic speech recognition transcribes the real audio with timing for each word, and libass draws the styled captions onto the frames. In QuickDesign's command-line tool this endpoint is reached through `quickdesign video subtitle`, and the quickdesign skill in anthropics/claude-plugins-community instructs Claude to call that command once generation is complete.